**Client-side fallbacks middleware**

The client-side fallbacks middleware was a client feature added in version 0.9.0 (2026-06-09) of Anthropic.Bedrock, the Amazon Bedrock package of the Anthropic C# SDK. It was intended for API providers that do not support server-side fallbacks, and it handles fallbacks in the client instead. Version 0.9.0 also added support for server-side fallbacks on refusal.